**Whether auto-connect reaches Users, Admins and Owners**

Members whose custom role grants it are reached by an MCP server's enterprise managed authorization (auto-connect). A separate question is whether it also covers people who have a built-in role instead of a custom one, for example User, Admin or Owner. The Claude Compliance API (`GET /v1/compliance/activities`) answers that on each settings change, regardless of the way built-in role access has been set up. The answer describes whom managed authorization reaches afterwards, and it is stored in `built_in_roles_included` on the `mcp_server_managed_auth_updated` activity.